A property fund's investment associate is preparing a committee memo. The template asks for a brief summary, the assumptions behind the outlook, the main risks, a conclusion, and a table of figures. He wonders how much of that Claude could help draft from a named economic research provider. The listing for the Oxford Economics MCP connector, a plugin in the Claude marketplace, says it can be used to generate "concise explanations, summaries, report-backed analysis, assumptions, risks, conclusions, and data tables from Oxford Economics sources." Each part of his template appears in that list. The connector has two tools: EconomicAnalysis, which gives narrative answers grounded in Oxford Economics reports and research, and EconomicData, which returns numerical data and forecasts for single indicators or comparisons across regions.